Feeding a coding agent a vague request and revealing the details across many user turns tends to reduce token efficiency, and it sometimes hurts performance. The better pattern puts everything up front: what the task is, what the user intends, and which constraints apply, all written accurately in the first human turn. This matters most when a product limits how often users must interact. The pattern suits Claude Opus 4.8 because that model works more autonomously than its predecessors, and a clear initial brief also keeps down the additional token usage that follows later user turns.